# How to Collect the Values for a macOS Meeting SDK App

Anthropic's knowledge-work-plugins GitHub repository holds the Zoom plugin in its `partner-built/zoom-plugin` directory. The plugin's environment variables reference for the macOS Meeting SDK covers six settings: two app credentials (`ZOOM_SDK_KEY` and `ZOOM_SDK_SECRET`), two meeting details (`ZOOM_MEETING_NUMBER` and `ZOOM_MEETING_PASSWORD`), a role (`ZOOM_ROLE`) and a host token (`ZOOM_ZAK`). The steps below gather the first four, grouped by where the reference says to find them.

1. **Open the app's credentials.** In Zoom Marketplace, go to the Meeting SDK app and then to App Credentials.
2. **Record the key and the secret.** The value for `ZOOM_SDK_KEY` serves as the SDK signing identity, and the value for `ZOOM_SDK_SECRET` serves as the server-side signing secret. The reference requires both.
3. **Find the meeting identifier.** Set `ZOOM_MEETING_NUMBER` whenever the app will join or start a meeting. Three places supply it: the Zoom invite, the web portal and the Meetings API.
4. **Check the passcode.** `ZOOM_MEETING_PASSWORD` stores the meeting passcode. Its requirement is conditional, so it is not among the variables that are always required. Look for it in the Zoom invite details or retrieve it from the Meetings API.

Steps 3 and 4 overlap in their origins. The invite and the Meetings API are each listed for both the number and the passcode, whereas the web portal is listed only for the number.

The remaining two variables come from elsewhere: the role from the app's business logic, and the host token from the Zoom REST API token flow.